Producing a TRES Finance report through code ends with a `link` field, which is used once polling of the `report` query shows `status=DONE`. Before the polling comes an export mutation chosen according to the report's `entitiesType`, and before that a call to `availableReportTypes`, which verifies that the report exists and returns both `exportType` and `entitiesType`. This three-step sequence is how the tres-report-advisor skill, from the TRES Finance plugin for Claude Code, describes using the TRES MCP GraphQL API.